**Sharing ticket and error log integrations across Claude Code users**

Claude Code has more information to work with once it can reach an organization's error logs or ticket management system. Those connections are made through MCP servers. So that every user gains from them, a single central team should own the server setup and store the resulting configuration in the codebase. The file to check in is `.mcp.json`.